# Forum thread: "Which prebuilt worker do I install for Google Cloud?"

**Question**

We use Claude Managed Agents (beta) through Claude Models on Google Cloud (Anthropic managed) and want tool calls to run on our own machines. I created a self-hosted environment. Should I run `ant beta:worker poll` or one of the SDK workers, and where do I paste the environment key?

**Accepted answer**

Neither, and there is no key to paste. On this platform you write the worker yourself. A worker is the process that claims queued sessions and executes the agent's tool calls, and yours does so by calling the Environments Work endpoints directly.

An environment key generated in the Claude Console isn't accepted here, just as it isn't on Claude Platform on AWS. Your worker authenticates with Google Cloud credentials. Grant its identity `roles/claude.user` on the project, and that one role carries every permission a worker needs. Since the agent's tool calls execute in your infrastructure, store those credentials where tool calls can't get at them.

At startup, supply two values:

- The environment ID.
- A worker ID that no other worker uses.

Each time the worker polls for work, it should send that same worker ID in the `Anthropic-Worker-ID` header. The connection check reads a queue statistic named `workers_polling`, and only workers that send the header are counted in it.

**Follow-up**

So I can uninstall `ant` completely?

**Reply**

The worker doesn't use it, but your own machine still needs either the `ant` CLI or the SDK. That's where you read queue stats and create sessions.